A connector in the Claude apps is a link between Claude and an outside app or service. A calendar, a collection of documents and an issue tracker are typical examples of what sits on the other end. Once the link exists, Claude can do two kinds of work with that service: find information held there and take actions for the user. People add connectors to their own Claude account in claude.ai or the Claude desktop app.